**What to do after trying a Claude Desktop SSH connection outside the app**

A connection that fails both in Claude Desktop and in your terminal belongs with the remote machine's administrator or your network administrator, who should receive the output. One that succeeds in the terminal suggests looking at whether your setup is among those that work there but not in Desktop. A question or warning about the host key that a machine presented should go unanswered until you have checked the key. On Windows, PowerShell may not find the command at all, in which case you install Microsoft's OpenSSH client to get `ssh`.